**Q: I always thought agent loops ran a fixed number of rounds. How many rounds does the Claude tool runner do before my loop exits?**

There is no fixed count unless you choose one. The tool runner (a beta feature of the Claude SDKs that runs tools and returns their results to Claude) ends its loop under any of three conditions:

1. Claude sends a message with no tool use in it.
2. The runner reaches `max_iterations`, which applies only when you have set it.
3. Your own code runs `break`, which you may do at any iteration.

With no limit and no `break`, the loop lasts until Claude stops requesting tools. The limit is spelled `maxIterations` in C# and PHP, `.maxIterations()` in Java, and `MaxIterations` in Go.